Amara is adding a question box to a library's website, with Claude answering what visitors type. She keeps postponing any testing because her prompt does not feel finished.

In a prompt evaluation (eval) workflow, the process of scoring a prompt's responses and improving it in rounds, the first step asks only for an initial draft. That draft serves as the baseline for testing and improvement, so it can be simple. A Python f-string template with a placeholder for the input is enough:

```python
prompt = f"""
Please answer the user's question:

{question}
"""
```

The `{question}` placeholder is where each sample input from her evaluation dataset gets merged in later. Once this version has been run through Claude and scored by a grader, Amara has a baseline score against which her later rewrites can be compared.